**Cleaning up the old folder without emptying a mount**

Kenji replaced `/etc/claude-desktop-ssh` on a host for Claude Desktop SSH remote sessions, and he would like to delete `/etc/claude-desktop-ssh.old` right away. `ls -ld /etc/claude-desktop-ssh.old` shows that it isn't a link, so removal takes three steps, all as root.

First, he closes the folder to other accounts:

```bash
[ ! -L /etc/claude-desktop-ssh.old ] && chown root:root /etc/claude-desktop-ssh.old && chmod 0700 /etc/claude-desktop-ssh.old
```

Next, he unmounts whatever this command lists, because removing the folder would otherwise empty those mounts:

```bash
grep ' /etc/claude-desktop-ssh\.old' /proc/self/mountinfo
```

The deletion has to wait. Only once he no longer needs the folder, and after the host's next restart, does he run:

```bash
rm -rf -- /etc/claude-desktop-ssh.old
```